So that a proposed cause of a defect can be checked, it should come with a test that would confirm it or kill it. Claude for Manufacturing attaches such a test to each candidate explanation, orders the candidates by the strength of their evidence, and records evidence for and against at the level of the individual link rather than only for the whole chain. This is how candidate causal chains are constructed in the plugin's root-cause-capa skill.